Smart reports, the Claude Enterprise feature that analyzes how a team uses Claude, can be removed after they have been created. Admins hold this ability, and it extends to any report. An admin who decides that a particular smart report should no longer exist in the organization is able to delete it.